A business journalist is writing about a niche industry. He can describe the kind of company he wants in a sentence, but he knows few of their names.

Harmonic, a listing in the Claude marketplace on claude.com that can be added to Claude, lets users find companies matching specific criteria using natural language, meaning ordinary sentences. He can state his criteria in plain words, and the search runs over Harmonic's proprietary data, which the listing says covers millions of companies. Two of Harmonic's tools concern finding companies:

```
search_companies_natural_language
typeahead_company_name
```

The first is named for the natural-language search the listing describes. The second has company names in its title. The Harmonic page gives these tool names without parameters, so the journalist works from the names and the listing's description.